A release engineer at a game studio is writing a script that tests the studio's Plugin collections before anyone connects them. She wants to search the documentation for the types that describe problems found in such checks, but she doesn't know their names.

The beta Plugin Marketplaces reference of the Claude API defines three validation-related object types for plugin marketplaces, the places Plugins live in:

```
BetaPluginMarketplaceValidationPluginErrorObject
BetaPluginMarketplaceValidationPluginWarning
BetaPluginMarketplaceValidationPluginWarnings
```

All three share the prefix `BetaPluginMarketplaceValidationPlugin`. One name ends in `ErrorObject`, and the other two end in `Warning` and `Warnings`. Those last two differ only by a final "s" and are separate object types, so she should copy the names carefully.

The same reference covers the two validation endpoints, `POST /v1/organizations/plugin_marketplaces/validate_repository` and `POST /v1/organizations/plugin_marketplaces/validate_archive`, which check whether a marketplace would synchronize into claude.ai.